Can a developer get a reply from Claude Opus 5.6 with thinking switched off? Neither obvious route on the Claude API works. Sending `disabled` produces a 400 error, and so does sending `budget_tokens`; Claude Sonnet 5.6 and Claude Opus 5.5 reject both in the same way. Saying nothing about thinking leaves it on, because Opus 5+ and Sonnet 5+ treat a request that has no `thinking` parameter as a request for adaptive thinking. For these three models the only accepted mode is `thinking: {type: "adaptive"}`.